Enforcement posture is a setting that the IP Counsel Plugin (`ip-legal`) in Anthropic's claude-for-legal repository collects during setup. The plugin asks where the user lands on the aggressive / measured / conservative spectrum for sending assertion letters, and it asks who approves sending each letter type. The chosen posture flips the defaults of three skills: cease-and-desist, takedown and infringement-triage.